Must a team finish building a quality test before looking into speed? A developer of a genealogy app thinks so. Her Claude API feature turns census records into family narratives, runs slowly, and has no eval, the test that scores whether its answers are still good.

She can start now. `/claude-api latency-optimize` does not need an eval to produce the latency profile (where the time goes), the list of options, or proposed diffs. What waits on the eval is the verdict: until one shows that quality held, and a measurement shows that the wait fell, each change is a proposal and any timing is labeled "quality not checked".

`/claude-api build-eval` creates the missing eval. The latency command mentions the gap once and offers it once, and on a yes it carries on building the eval in the same session.